**Coming from plain request-and-response APIs, I figured a Claude Managed Agents session vanishes once my script exits. Is anything left behind?**

Yes, the transcript stays. In Claude Managed Agents (beta), a session is where Claude uses its tools to work on a task, and it is a stateful resource, not a one-off call. Its transcript persists until you, the developer, delete it. Your script exiting isn't a deletion, so the record is still there afterward.

If you don't want old transcripts to accumulate, make deleting them an explicit step in your own workflow. On a related point, Managed Agents is not eligible for zero data retention (ZDR), except for self-hosted Managed Agents under Legacy ZDR.